**What `ant apply` manages**

Five kinds of Claude Platform resources can be created and updated with `ant apply`: agents, environments, skills, memory stores, and deployments. The command arrived in version 1.30.0 of the `ant` CLI on September 3, 2026. Each resource is described in a file in your repository. You then run:

```
ant apply
```

It prints a plan, which you approve. The command also writes a lockfile named `claude-lock.json`. Commit that file, because it is what makes later runs, whether on your machine or in CI, update the same resources instead of creating new ones.